**How do I turn subagents on or off for a Managed Agents agent in Terraform?**

In the Anthropic Terraform provider, the `anthropic_beta_agent` resource controls this through `multiagent.multiagent_20261001.subagents`, which decides whether the agent can spawn session threads. You choose one of two optional nested attributes. `disabled` has no fields, so you write it as an empty object. `enabled` accepts two optional attributes, `inline_agents` and `predefined_agents`, which govern the agents available for those threads. The setting defaults to enabled.

```terraform
# Off
multiagent = { multiagent_20261001 = { subagents = { disabled = {} } } }

# On, with inline agents allowed
multiagent = {
  multiagent_20261001 = {
    subagents = { enabled = { inline_agents = { enabled = {} } } }
  }
}
```